The session-scoped Files API list in Claude Managed Agents (beta) picks up whatever the agent writes to `/mnt/session/outputs/`, though not instantly. A file shows up shortly after the agent finishes writing it, which can be a few seconds after the session has gone idle. If something you expected is absent, wait briefly and list again. A file's presence in the list means that its upload is complete.